A platform engineer at a travel booking company scripts the setup of many Claude workspaces. His script has registered an Amazon S3 bucket with Anthropic, and he wants it to verify the bucket without anyone clicking through a dialog.

Activation in the Admin API does this for customer-owned storage under Enterprise Frontier Safeguards (EFS, in beta). An External Storage is Anthropic's record of the bucket, and activating it asks Anthropic to check the setup. The request carries no body, only the record's ID. With the Python SDK:

```python
client = anthropic.Anthropic()

storage = client.beta.organization.external_storage.activate(
    "estrg_01SDCCSbTxrXDpWc1phhtcfK"
)

print(f"status: {storage.status.type}")
```

While the request runs, Anthropic checks the bucket, its KMS key, and the roles for Sealed Safety Data. When every check passes, `storage.status.type` is `available`, and the script can move on to attaching the bucket to a workspace.